**When a team's account refuses a model**

Requests from a team can end up at a later upstream, such as a shared one, if the team's own upstream refuses the model they asked for. The Claude apps gateway picks the next entry in the order available to those developers, provided it serves that model. This happens with upstreams restricted by `groups` (Claude Code v2.1.314 or newer on all replicas), and the trigger is a model denial returned as a `403` of the kind that fails over.